**Asking Claude a question about a picture**

A developer who wants Claude to say what a picture shows sends the picture and the question together in one user turn of the Messages API. To hold both, the message's `content` becomes a list with two typed entries. One has `"type": "image"` and a `source` object that supplies the picture; the other has `"type": "text"`. In the Python SDK examples, the image entry comes ahead of the text.

```python
messages = [{
    "role": "user",
    "content": [
        {"type": "image", "source": {"type": "url", "url": "https://example.com/image.png"}},
        {"type": "text", "text": "Describe this image"}
    ]
}]
```